**How does Claude Code decide the context window when I pin a Bedrock-style model ID?**

*I set `ANTHROPIC_DEFAULT_OPUS_MODEL` to my provider's ID, which isn't Anthropic's plain model name. Does Claude Code know how big the window is?*

Claude Code tries to match your pinned ID to a model, and the context window follows from the model it matches. One way to get a match is for the ID to contain the model's Anthropic API ID. The Amazon Bedrock ID `us.anthropic.claude-opus-4-8` contains `claude-opus-4-8`, so Claude Code treats it as Opus 4.8. Another way is an entry in `modelOverrides`, the setting that maps Anthropic model IDs to provider-specific strings. If an entry maps a model to your ID, Claude Code matches the ID to that model and uses that model's default window.